Uncompressed 16-bit little-endian PCM, typically sampled at 32000 Hz in mono (1 channel) or stereo (2 channels), is the raw audio format of the Zoom Meeting SDK on Linux. An app reads the rate in Hz with `GetSampleRate()`, the channel count with `GetChannelNum()` and the length in bytes with `GetBufferLen()`, all `uint32_t`. The audio buffer comes from `GetBuffer()` as a `char*`. The partner-built Zoom plugin's Linux reference documents these methods on the class `AudioRawData`.